Traffic that shares the combined Opus 4.x rate-limit pool on Claude Platform moves to a separate bucket when it is upgraded from Claude Opus 4.8 to the next Opus. The same upgrade halves the prompt-cache minimum, 1024 tokens down to 512, and keeps the feature set as a drop-in change. That model is Claude Opus 5, aimed at complex agentic coding and enterprise work, with its main strengths in deep reasoning, test-time compute scaling, and agentic and long-horizon work. It sits below the Fable models, which remain the highest-capability tier.